**Yesterday I moved a Claude project from `team-a` to `team-b`. Today's report still puts new usage under `team-a`, and some rows have no value. Did the update fail?**

What you describe matches normal report timing for project tags, which are in beta in the Claude Admin API. A tag change can take some hours to reach reports. During that gap, usage that happened after the change can appear under the previous value or under no value at all. Reports usually correct this within 1 or 2 days.

To confirm the project's tags directly, read them with Get Project Tags, under `https://api.anthropic.com/v1/organizations/apps`:

```
GET /projects/{claude_project_id}/tags
```